**Allowed domains and MCP connectors in shared environments**

The **Allowed domains** field can decide whether MCP connectors are available in a shared Claude Code cloud environment (Team and Enterprise plans). If the environment is set to **None**, or was ever saved at **Limited** with **Allow package managers** cleared, its sessions can start without connectors whose hosts aren't listed. An Owner keeps a connector that a member enables on a session or scheduled task by selecting **Limited** and adding the host of the connector's server URL to the field. Sessions started after that change receive the connector.